# Glossary: Files, MCP and Session Calls in Claude Managed Agents (Python SDK)

These terms appear in Python code for Claude Managed Agents, whose calls live under the SDK's `client.beta` namespace.

**Archive.** The operation `client.beta.sessions.archive(session_id=...)`. It is a call of its own, distinct from deletion.

**Delete.** The operation `client.beta.sessions.delete(session_id=...)`. Like archiving, it identifies its target by session ID.

**Input file.** A file that travels toward the agent. `client.beta.files.upload` sends it, and a session mounts it through the `resources` argument.

**`mcp_servers`.** The argument of `client.beta.agents.create` that declares MCP servers. An entry has three keys, `type`, `name` and `url`, as in `{"type": "url", "name": "my-tools", "url": "https://my-mcp-server.example.com/sse"}`. Authentication is not part of it.

**`mcp_toolset`.** The entry in an agent's `tools` list that gives the agent a declared server's tools. It points at the server by name: `{"type": "mcp_toolset", "mcp_server_name": "my-tools"}`. The value must match the `name` in `mcp_servers`.

**Output file.** A file that the agent wrote to `/mnt/session/outputs/`. It travels back to the developer in two steps: `client.beta.files.list` with `scope_id=session.id` finds it, and `client.beta.files.download` fetches it.

**Session ID.** A string that begins with `sesn_`, for example `"sesn_011CZxAbc123Def456"`.

**Session list.** The result of `client.beta.sessions.list()`, which covers sessions in the plural.

**Session object.** What `client.beta.sessions.retrieve(session_id=...)` returns for a single session. Two of its fields are `status` and `usage`:

```python
session = client.beta.sessions.retrieve(session_id="sesn_011CZxAbc123Def456")
print(session.status, session.usage)
```

**Vault.** The store for the credentials of an MCP server's URL. The session, not the agent, attaches it, by passing `vault_ids=[vault.id]` at creation.